**`vscode://anthropic.claude-code/open` links and plugin installs in VS Code**

`vscode://anthropic.claude-code/open` links, handled by the Claude Code extension for VS Code, went back to accepting prompts over 5,000 characters in version 2.1.337, released December 4, 2026. That release also changed how the extension installed plugins: it asked only for options that were required and had no default, and it showed no restart banner after they were saved.